An Entra ID app registration is required for in-app Entra ID sign-in in Claude Desktop on 3P (third-party) with Microsoft Foundry. The administrator creates it in the Microsoft Entra admin center (https://entra.microsoft.com) under **Identity → Applications → App registrations → New registration**. Two values from the registration must be recorded: the **Directory (tenant) ID** and the **Application (client) ID**. This registration step applies to in-app sign-in only.